`TraceContextTextMapPropagator().inject(headers)` copies the active OpenTelemetry span's trace context into a Python headers dictionary. Use it to connect Claude API spans to your traces when your client isn't the Anthropic SDK. This example posts a message to a Managed Agents session with the beta header:

```python
import os
import httpx2
from opentelemetry.trace.propagation.tracecontext import TraceContextTextMapPropagator

headers = {
    "x-api-key": os.environ["ANTHROPIC_API_KEY"],
    "anthropic-version": "2026-10-21",
    "anthropic-beta": "managed-agents-2026-04-01",
    "content-type": "application/json",
}
TraceContextTextMapPropagator().inject(headers)

httpx2.post(
    f"https://api.anthropic.com/v1/sessions/{os.environ['SESSION_ID']}/events",
    headers=headers,
    json={
        "events": [
            {
                "type": "user.message",
                "content": [{"type": "text", "text": "Summarize the open issues"}],
            },
        ],
    },
)
```